Eligibility for zero data retention (ZDR) among end customers, the customers using Claude through your product or platform, is settled in one of two ways with Claude API user profiles. On one route, your organization offers ZDR and checks which end customers are eligible. On the other, end customers apply to Anthropic for ZDR and you run no check of your own. The application route is yours only if Anthropic has told you that your end customers apply that way.